**Got a 404 `thread_not_found` partway through a Claude conversation. How do I get going again?**

Replay it. On message threads (beta, Messages API), a replay means starting a new thread from the history your application saved. Send every message of the conversation from your own copy, put `system` and `tools` back in, and mark the request as a create:

```json
"thread": {"type": "create"}
```

The response has a new `id`. Use it as `previous_message_id` on the next continue request, and drop `system` and `tools` again from that point on. There's no API for reading a message thread back, so the replay depends on your having kept all the messages, Claude's replies included.